It is late in an on-call shift, and Hannah wants a quick look at what an agent did in one thread without writing a program. She has a terminal, AWS credentials in her environment, and the two IDs from an alert.

One curl command against the beta List Session Thread Events endpoint of Claude Managed Agents on Amazon Bedrock does it. She sets `AWS_REGION`, `SESSION_ID` and `THREAD_ID`, along with her access key ID, secret access key and session token, then runs:

```bash
curl https://bedrock.$AWS_REGION.amazonaws.com/anthropic/v1/sessions/$SESSION_ID/threads/$THREAD_ID/events \
    -H 'anthropic-version: 2026-10-21' \
    -H 'anthropic-beta: managed-agents-2026-04-01' \
    --aws-sigv4 "aws:amz:$AWS_REGION:bedrock" \
    --user "$AWS_ACCESS_KEY_ID:$AWS_SECRET_ACCESS_KEY" \
    -H "x-amz-security-token: $AWS_SESSION_TOKEN"
```

The call signs the request with AWS SigV4 and sends the version and beta headers. A successful reply contains the thread's events in a `data` array, up to 1000 per page by default, plus a `next_page` cursor if further events remain.